**Product surfaces in the Analytics cost report**

The Get Cost By Dimension endpoint of the Claude API, `GET /v1/organizations/analytics/cost`, reports an organization's cost in USD split by the dimensions named in `group_by[]`. It is in beta (header `anthropic-beta: analytics-usage-cost-2026-08-24`), needs an API key with the `read:analytics` scope or an Admin API key, and returns a 400 error to organizations with HIPAA readiness enabled.

When product is among the grouped dimensions, each row's `group.product` names the surface that produced the cost. Values include `chat`, `claude_code`, `cowork`, `office_agent`, `claude_in_chrome`, `claude_design`, `claude_tag`, `chat_cowork_unified`, `claude_meetings` and `science`. `claude_tag` stands for Claude Tag, the Claude product in Slack, and `cc_security_autopatch` marks work that Claude Security runs for the organization. Without product grouping the field is null. A grouped row can be null too, when its usage cannot be tied to a known surface, and some unattributed usage is labeled "other".

Three values have boundaries that need care.

`chat_cowork_unified` is Chat and Cowork unified, which places Cowork's features inside claude.ai chat. A member who has it turned on has chat and Cowork usage reported here and not under `chat` or `cowork`. The value works as a filter only where Chat and Cowork unified is available.

`claude_meetings` holds work that Claude Meetings runs for the organization as opposed to a user account. Part of that work lands under `claude_code`, including work from before the organization's reports began to show `claude_meetings`. Other Meetings usage, such as Claude using a member's connectors in a meeting, counts as that member's own usage.

`science` is Claude Science. Use of the Claude Science plugin in chat and Cowork can appear under `chat`, `cowork` or `chat_cowork_unified` instead.